Strategic Fit Analysis is the centerpiece of the Corporate Development (Corp Dev) template in the S&P Global plugin's tear-sheet skill, and it gets distinctive formatting. Its text is set at 9.5pt, written as `size: 19`, slightly larger than standard body text. Bullets use the standard indented block style from the skill's global style config, with a 360 DXA left indent. Left-border accents are not to be applied, because the template says they render inconsistently in docx-js.